A legal operations analyst counts a dozen systems her lawyers use and cannot link all of them to an AI assistant before the trial. Which ones come first? Anthropic's adoption roadmap in "Claude for the legal industry" says the connector set for a Claude pilot usually starts with the Microsoft 365 connector, which gives access to Outlook, Teams, SharePoint and OneDrive. To that, teams add one or two systems the pilot group relies on most. Common starting points are iManage or NetDocuments for matter files, Thomson Reuters for research, and Ironclad or DocuSign for contracts. Firms have two ways to get them: install each one a la carte as an MCP connector, or access them inside one of Anthropic's legal plugins.